**Server-side rasterization of PDFs**

Server-side rasterization is how the Claude API turns each page of an uploaded PDF into an image. The developer has no control over the sizes it uses. Because Claude's coordinates are pixel positions in the image it processes, a box or point returned for a PDF page cannot be reliably mapped back to the page. Applications that need coordinates should rasterize the pages to images themselves and send those images instead.